Chloe, a solo app developer, sat down one Friday with three small questions about Claude Code. She needed to find one setting without scrolling, check which update track she was on, and see her statistics for only the past week.

Claude Code 2.1.6 extended three commands in ways that fit. It added search to `/config` for quickly filtering settings. It added an Updates section to `/doctor`, showing the auto-update channel and the available npm versions (stable/latest). It also added date range filtering to `/stats`, where pressing `r` cycles between Last 7 days, Last 30 days, and All time. Chloe could search in `/config` for her setting, read the Updates section in `/doctor`, then open `/stats` and press `r` until Last 7 days appeared.